**Q: Our official plugin's `$.telemetry` call got rejected in Claude Code. What does the telemetry mod block specifically for official plugins, and could a same-named plugin be confused with ours?**

For an official plugin, Claude Code's `telemetry` mod refuses an event already named `tengu_…`, a property under a name the CLI reserves (in any letter case, though under some names only a Choice is refused), and a Choice that names a model. A Choice is a string named together with the list it is chosen from. The refusal names the key that was sent, which shows what to change.

Same-named plugins are kept apart. The id used is that of the copy that made the call, so another plugin with the same name is served, or refused, as itself.